**Seeing which federation issuers an organization has**

An administrator who wants to know which federation issuers exist in their organization, for example whether one named `github-actions` is present, can get them from the Claude API with a GET request to `/v1/organizations/federation_issuers`. That endpoint is named List Federation Issuers. Results arrive in pages of 20 by default, and archived issuers appear only when they are requested. Authentication is by OAuth access token carrying the `org:admin` scope; an Admin API key does not work for this call.